A genealogy site summarizes scanned parish records in large bulk submissions to Claude, and the backlog keeps growing. An engineer proposes adding the quicker-output setting to those jobs. A colleague suggests also using it for traffic under the company's Priority Tier commitment.

Neither plan works. Fast mode, the `speed: "fast"` setting that delivers up to 2.5x higher output tokens per second at premium pricing, is not available with the Batch API. It is likewise not available with a Priority Tier commitment.

The site's bulk summaries therefore stay in the Batch API without `speed: "fast"`. Fast mode can serve the interactive part of the product, such as a visitor asking about one record and watching the answer stream in. That is a regular Messages API request, outside any Priority Tier commitment, to a supported model like Claude Opus 5.5.